**Which component actually writes the trace headers on a Claude API call? I logged outbound requests from my Python app and I'm trying to work out what controls `traceparent`.**

Your application's OpenTelemetry propagator writes them. A propagator is the piece that puts trace context into request headers, and the Anthropic SDK uses the one you registered each time it calls the Claude API. If `traceparent` is absent from your logs, register the W3C trace context propagator with OpenTelemetry.

In the opposite situation, where HTTP client instrumentation already adds those headers, tell the SDK to stop sending them:

```python
from anthropic import Anthropic

client = Anthropic(open_telemetry={"propagation": False})
```

The SDK continues to emit spans with propagation off. This option exists in every Anthropic SDK except C#.